A public web form was the first idea at a wedding-venue planning service: anyone types a company name, pastes the URL that identifies their Claude agents, and the two are linked.

That URL is the customer issuer used by workload authorization grants in Claude Managed Agents (beta, available by request). It is an Anthropic URL identifying the organization that runs the agents, and the authorization server later matches each grant's `iss` claim against the stored value. The open form confirms nobody's identity, so it is the wrong way to collect it. The operator should get the URL from the customer only through a channel where the customer's identity can be confirmed.

The value also needs a format check. It must start with `https://identity.anthropic.com/issuers/`, as in `https://identity.anthropic.com/issuers/iss_abcdefghijklmnopqrstuv`. The full URL is then stored with that customer's account.